**Why do I see `global.anthropic.claude-sonnet-5-5` in a colleague's config when mine just says `claude-sonnet-5-5`?**

Both strings name Claude Sonnet 5.5, and the difference is the platform. Your colleague's ID is the one for Amazon Bedrock (bedrock-runtime). Bedrock is where the model ID takes a prefix, and it has two forms:

- Amazon Bedrock: `anthropic.claude-sonnet-5-5`
- Amazon Bedrock (bedrock-runtime): `global.anthropic.claude-sonnet-5-5`

Your unprefixed `claude-sonnet-5-5` is correct on the Claude API, Claude Platform on AWS, Microsoft Foundry, and Claude Models on Google Cloud, both Google managed and Anthropic managed. Watch the AWS case: Claude Platform on AWS takes the plain ID, so being on AWS does not by itself call for a prefix.